A firmware IDE's assistant panel collapses build and test logs to keep the sidebar tidy. Asked which test failed, its Claude Fable 5.1 agent reruns a command to put the log in front of the engineer, who never sees it.

Unless told that the product collapses or hides tool output, Claude Fable 5.1 might run commands to "show" results that the UI doesn't display. Each time hidden tool output goes back, follow it with a turn-scoped system message: a `role: "system"` entry in `messages` with `clear_at: "next_user_message"`. The feature is in beta and requires the header `mid-conversation-system-clear-at-2026-08-21`. The message text:

```text
Only you see that command's output — the user's terminal shows at most a few lines of it. If the user needs to read any of it, put it in your reply.
```

The API clears earlier copies once a later user message exists.